**A prior authorization review from start to finish: the prior-auth-review-skill in sequence**

The prior-auth-review-skill, in Anthropic's anthropics/healthcare GitHub repository, guides Claude through a health insurer's review of a prior authorization (PA) request. It saves progress in JSON "waypoint" files. Once the connector check and input file prompt are done, the run follows this order.

**1. Check for unfinished work.** Claude looks for `waypoints/assessment.json`. If the file exists and its status is not "assessment_complete", Claude is told to display:

```
Found incomplete PA request: [Request ID]
Resume this request? (Y/N): ___
```

Y loads the assessment and continues to Subskill 2. N archives it and starts a new request. When no file exists, the review begins at Subskill 1.

**2. Subskill 1, Intake & Assessment.** By the skill's estimate this stage takes 3-4 minutes, and it writes its consolidated result to `waypoints/assessment.json`. A checkpoint follows:

```
Ready to proceed to Subskill 2? (Y/N): ___
```

Answering N saves the work and exits.

**3. Subskill 2, Decision & Notification.** Following `references/02-decision-notification.md`, Claude loads the assessment, has the recommendation confirmed or overridden, generates content specific to the decision, creates a provider notification letter and documents the audit trail. The outputs are `waypoints/decision.json` and `outputs/notification_letter.txt`. The skill estimates 1-2 minutes.

**4. Final summary.** A concise completion message gives the request ID, member, service and decision outcome, plus the authorization number and validity dates if the request was approved. It also lists the files generated and next steps for that type of decision. The user can then view the decision letter, start a new PA review or exit.